An accounting firm lets plugins arrive in three ways: a pipeline uploads some, others are uploaded in claude.ai, and some come from publish requests that get accepted. A developer sketches three separate listeners to count them.

One listener is enough. On the Compliance API Activity Feed of a Claude Enterprise organization, `claude_plugin_created` is emitted for a plugin created by an upload, whether through the Plugins API or in claude.ai, and for one created by an accepted request to publish. Plugins created by a Git synchronization are the exception, as they emit only `claude_plugin_version_created`.

The counter should ignore the similarly named `marketplace_created`. That event concerns the container rather than a plugin: it is emitted when the first upload creates the library marketplace.